**My understanding is that the Claude Code iMessage plugin needs no API token at all. Is that really true, and what do I have to set up instead?**

That's correct. The iMessage channel plugin for Claude Code has no token to save and no `.env` file, because it reads the Messages database at `~/Library/Messages/chat.db` directly.

Setup at the operating-system level comes down to two macOS permissions. The first is Full Disk Access, which lets the plugin's server read `chat.db`. The second is a one-time Automation prompt that appears when the server first sends a message. The plugin's status skill, `/imessage:configure`, can test Full Disk Access, but it has no way to check the Automation prompt, so a clean status report says nothing about that second permission.